**Q: We hide deleted users in our Claude Enterprise cost export. My loop stops as soon as a page has fewer rows than `limit`, since that means it's the last page. Lately we're missing people. What's wrong?**

A short page doesn't signal the end. On the legacy `GET /v1/organizations/analytics/user_cost_report` endpoint, `exclude_deleted_users=true` omits rows for users marked `deleted: true` (the default is false), and a page may then hold fewer than `limit` rows even when more follow.

```
GET /v1/organizations/analytics/user_cost_report?starting_at=2026-03-01T00:00:00Z&exclude_deleted_users=true&limit=100
```

Drive the loop from the response instead: while `has_more` is true, pass `next_page` as the `page` parameter of the next request. The endpoint requires a Claude Enterprise plan and a `read:analytics` API key.